**Dropping headers without breaking tools**

A tool in your sessions can break if Claude Code's self-hosted Agent Proxy removes a header that the tool depends on, so confirm that no tool needs a header before you have it dropped. Calls to the Anthropic API aren't exempt from this removal. In particular, dropping `Authorization` means your runners have to be registered directly. The environment variable that holds the list of headers to drop is `SELF_HOSTED_AGENT_PROXY_STRIP_HEADERS`.